To stretch a Claude API prompt cache entry from the default 5 minutes to 1 hour, a Go developer writes the cache marker as a struct literal that states the TTL (time to live). The Claude Go SDK constant for the 1-hour value is easy to mistype because "TTL" occurs twice in a row: `anthropic.CacheControlEphemeralTTLTTL1h`.

```go
System: []anthropic.TextBlockParam{{
    Text:         longSystemPrompt,
    CacheControl: anthropic.CacheControlEphemeralParam{TTL: anthropic.CacheControlEphemeralTTLTTL1h},
}},
```